For weeks, a developer at an antiques auction site has typed "probably luck" into a shared spreadsheet beside any prompt tweak whose title-writing score barely moved. She would like the eval report to carry that caution itself.

The hillclimb state schema (v2) behind Claude Platform's eval report has a field for it. A `SplitScore`, the object that holds a score with its optional statistics, accepts a boolean named `significant`. It is judged against the baseline variant, the starting version that comes first in `variants`. When the value is false, `report.html` greys out the score and badges it "within noise":

```json
{ "score": 0.74, "ci_lo": 0.66, "ci_hi": 0.82, "n": 50, "significant": false }
```

A reader who sees the grey figure knows that this tweak has not been shown to differ from the baseline. The field is optional, and the greying is tied to the value false.